**Frequently asked questions: Claude customer-managed encryption keys on AWS KMS**

*What does the setup involve?*
A customer-managed encryption key (CMEK) is a key that your organization creates and controls. With AWS KMS there are three stages: you create the key, you grant Anthropic access by writing its key policy, and you put the key to work in Claude Platform or Claude Enterprise.

*Does every organization follow those same instructions?*
No. Look at the Claude Console sidebar. When it reads **Account managed by AWS**, a separate procedure applies, the one for CMEK on Claude Platform on AWS.

*Can Claude Code walk me through it?*
Yes. Give Claude Code this prompt:

```text
/claude-api help me configure a customer-managed encryption key with AWS KMS
```

*Must the key live in a particular AWS region?*
Any AWS commercial region is accepted. If latency matters to you, pick `us-east-2`, which gives the lowest.

*Can I restrict the key so that only some workspaces are covered?*
You can. A key can be limited to specific Claude workspaces by listing the compartment IDs of those workspaces.

*CloudTrail shows access-denied errors after the key was checked in Claude. Is something broken?*
Those entries are normal. Every check of the key in Claude writes four access-denied errors to CloudTrail, so two checks account for eight. They are expected, and you can filter them out.